**I'm color-coding plugin scan results for our review board. Green for pass, red for fail, and everything else is harmless yellow?**

That lumps together results that mean different things. The Claude Enterprise Plugins API reports four values in `content_scan.assessment`:

- `pass`: the scan found nothing.
- `warn`: the scan found something that does not block use, or the scan failed and was allowed in claude.ai.
- `fail`: the scan found something that blocks use.
- `unknown`: there is no verdict.

Because an allowed failure shows up as `warn`, that value can't be read as harmless. Your board also needs a state for `null`: `assessment` is set only when `content_scan.status` is `completed`, so a scan reported as `processing` or `errored` has none.